A developer writing a log-analysis daemon in Rust calls the Claude API through a hand-built HTTP wrapper. He wrote his own structs, retry loop, and stream parser, and he is tired of maintaining them.

The Anthropic Rust SDK, launched in public beta on December 16, 2026, replaces that code. It offers typed requests and responses, streaming, structured outputs, retries, pagination, and OpenTelemetry tracing. The crate is on crates.io under the name `anthropic`:

```bash
cargo add anthropic
```

His structs give way to the SDK's types, and his retry and streaming code can go. The daemon also gains paging through list results and trace export without new wrapper code.

Versioning needs care during the beta. Until version 1.0, minor releases of the Rust SDK can include breaking changes, so he should rebuild and test the daemon before adopting each new minor release.